# Planning Conversation: Two Engineers Scope a Claude-Powered Marketplace Chat

**Ines:** Our buyers and sellers write in different languages, and we call Claude through Microsoft Foundry. Is multilingual support ready for production there?

**Tomasz:** Its status is stable. On Foundry it's listed for the Messages API, and the same goes for Amazon Bedrock, Amazon Bedrock (bedrock-runtime) and Claude Models on Google Cloud (Google managed).

**Ines:** What about Managed Agents?

**Tomasz:** Multilingual support is listed for both the Messages API and Managed Agents on three platforms: the Claude API, Claude Platform on AWS, and Claude Models on Google Cloud (Anthropic managed). It's stable on those too.

**Ines:** Each user sets a preferred language in their profile. Could Claude simply follow whatever they type?

**Tomasz:** It can infer a language from the conversation, but we already hold the user's choice. When users pick a language at runtime, that value should be interpolated into the system prompt, the standing instruction we send in the `system` parameter, rather than left for Claude to infer from the message.

**Ines:** The relay feature is different. A German seller writes, and a Korean buyer reads.

**Tomasz:** That's translation between two specific languages, so we name both: `Translate the user's message from German to Korean. Respond with only the translation.` We fill in the pair from the two profiles.

**Ines:** Our old pipeline romanizes Korean before storing it.

**Tomasz:** Then we send Claude the original text. Native script gives optimal results compared with transliteration. We should also think about cultural and regional context for each pair of markets, because a message can need more than a literal rendering to communicate well.